**Q: Does Anthropic's healthcare repo ship an actual protocol template for clinical trials, or does the skill build everything from scratch?**

It ships one. The clinical-trial-protocol skill is a Claude Code skill inside the healthcare plugin of the GitHub repository anthropics/healthcare, and it carries a clinical trial protocol template as an asset file. The path in the repository is:

```
plugins/healthcare/skills/clinical-trial-protocol/assets/FDA-Clinical-Protocol-Template.md
```

The skill's README describes the skill as generating protocols for medical devices or drugs in phase 2 or 3. It also states that the output is preliminary and does not constitute official Food and Drug Administration (FDA) or institutional review board (IRB) determination or approval.